**`execution_identity` on a thread's agent of `type: "agent"`**

On a Managed Agents session thread in the Claude API (beta), an `agent` object of `type: "agent"` includes `execution_identity`, typed `BetaManagedAgentsExecutionIdentity`. It is the execution principal, snapshotted from the agent at session creation. The field is always present. When runs carry no customer-named principal, its value is:

```json
"execution_identity": {
  "type": "service_account"
}
```